**Keeping an MCP client's tool list current**

A client that wants its view of a Model Context Protocol server's tools to stay up to date follows a subscribe, wait and refetch pattern in MCP 2026-07-28, provided the server supports `listChanged`. The updated tools come from a new `tools/list` call, and the signal to make that call is the server's `notifications/tools/list_changed` message. Before any such signal arrives, the server confirms the subscription with `notifications/subscriptions/acknowledged`. The request that starts the whole sequence is `subscriptions/listen`, sent with `toolsListChanged: true`.